An operations coordinator keeps the shared folders for a research desk. After an analyst runs the first two stages of a new company report, she finds just two files and asks whether a cover note went missing. Nothing is missing if the analyst used the initiating-coverage skill from Anthropic's financial-services repository. It tells Claude to deliver exactly one file for each of its first two tasks:

```
[Company]_Research_Document_[Date].md
[Company]_Financial_Model_[Date].xlsx
```

The first comes from Task 1 (Company Research) and the second from Task 2 (Financial Modeling). Completion summaries and extra documents are ruled out because, in the skill's words, they "waste context and are not part of the professional workflow." The two files themselves must be complete: the skill forbids abbreviated or simplified versions and forbids skipping required sections or tabs.